**Q: My Admin Console session in Claude for Government expired halfway through an edit. Do I lose what I typed?**

You can keep it by using **Sign in again**. In Claude for Government release 2026.12.07.1, the Admin Console's message for an expired session began offering that option, which opens sign-in in a new tab so that the page keeps what you typed. Pay attention to which account you use, though. The same release changed open Admin Console tabs to reload after a different account signs in on the same browser.